**We run on Claude Platform on AWS. I figured I'd send my Bearer key to api.anthropic.com for the token usage report like everyone else, right?**

No, both the host and the authentication differ. On Claude Platform on AWS, the beta Get Token Usage By Dimension endpoint is called at a regional `aws-external-anthropic` host, and the request is signed with AWS SigV4 rather than carrying a Bearer key:

```bash
curl -G https://aws-external-anthropic.$AWS_REGION.api.aws/v1/organizations/analytics/usage \
    -H 'anthropic-version: 2026-10-21' \
    -H 'anthropic-beta: analytics-usage-cost-2026-08-24' \
    --aws-sigv4 "aws:amz:$AWS_REGION:aws-external-anthropic" \
    --user "$AWS_ACCESS_KEY_ID:$AWS_SECRET_ACCESS_KEY" \
    -H "x-amz-security-token: $AWS_SESSION_TOKEN" \
    -H "anthropic-workspace-id: $ANTHROPIC_AWS_WORKSPACE_ID" \
    -d 'starting_at=2026-09-01T00:00:00Z'
```

Your region appears twice, in the hostname and in the signing string. The access key ID and secret go in `--user`, while the session token travels in the `x-amz-security-token` header.